**Professional background files for a Claude-built portfolio**

Professional background files are required context when Claude builds a portfolio site. They are uploads that capture the person's professional story, and they let Claude create a site that authentically represents the work. Typical files are a resume as a PDF, project descriptions as a PDF containing 3-5 detailed examples of the person's best work, and material on other achievements that the person wants to highlight.